**Q: Kotlin MCP client won't pick up my server path on Windows. What do I check?**

Work through these for the Model Context Protocol (MCP) Kotlin tutorial client. Double-check that the path to the server is correct, and switch to an absolute path if the relative one fails. On Windows, write the path with forward slashes or with escaped backslashes; either format works. Confirm that the server's runtime is installed: java for Java, npm for Node.js, or uv for Python. Finally, verify the file extension, which is `.jar` for Java, `.js` for Node.js and `.py` for Python.

```bash
java -jar build/libs/kotlin-mcp-client-0.1.0-all.jar C:/projects/mcp-server/build/libs/server.jar
java -jar build/libs/kotlin-mcp-client-0.1.0-all.jar C:\\projects\\mcp-server\\build\\libs\\server.jar
```